Staff at a dental practice keep asking Rosa, the office administrator, what the AI tool on their computers is actually doing and what it can be trusted with. She answers with guesses, and she would prefer to give an explanation that she understands herself.

The open online course "AI Fluency: Framework and foundations" on Claude Academy includes this among its learning outcomes. By the end, a learner can describe how generative AI and large language models work, including their key capabilities and their limitations. Both halves matter for Rosa's colleagues, who want to know what these systems do well and where they fall short. The course is intended for people at any stage of AI expertise, is listed at 4 hours, and teaches this background along with the Delegation, Description, Discernment, and Diligence competencies.